**Q: Long-running MCP tool calls in Claude Code: where were they added in 2.1.347, and how do I disable them?**

The feature is called MCP tasks, meaning long-running tool calls. Claude Code 2.1.347 added them in three places:

- in forks;
- in subagents in VS Code and Claude Desktop;
- in both of those apps, VS Code and Claude Desktop, on Bedrock, Vertex and Foundry.

One variable turns MCP tasks off. Set `CLAUDE_CODE_DISABLE_MCP_TASKS` to `1`:

```
CLAUDE_CODE_DISABLE_MCP_TASKS=1
```